**Finding a feature or checking a setup in the Zoom Video SDK for Windows**

A developer asking how to navigate to a particular controller in the Zoom Video SDK for Windows can use a map, five levels deep, that shows the way to every feature. In the Zoom plugin's `video-sdk/windows` skill, that map is the Singleton Hierarchy document at `concepts/singleton-hierarchy.md`. For a quick preflight pass or a debugging session, the skill offers a checklist sized at 5 minutes, kept in `RUNBOOK.md`.